# How a self-hosted Claude Code session waits for MCP servers

Self-hosted environments, in public beta on Team and Enterprise plans, run Claude Code cloud sessions on your own infrastructure through a runner process that you deploy. MCP servers supply extra tools to those sessions, and a server may still be connecting when a session begins. The session therefore pauses briefly at two separate points. A server that misses a wait has no tools on offer when the first turn starts, and its tools become available later without the operator doing anything.

The first wait happens at session startup, before the tool list is first taken. It lasts up to 5 seconds by default and covers any HTTP or SSE server whose entry sets `alwaysLoad: true`. Setting `MCP_CONNECTION_NONBLOCKING=0` in the runner's environment extends it to all servers. Otherwise HTTP and SSE servers connect in the background. Time spent here makes the session slower to initialize, and `MCP_CONNECT_TIMEOUT_MS` changes the 5-second default.

The second wait belongs to the first turn. Once the message arrives, the turn holds for up to 2 seconds for stdio servers that are still connecting, which delays the first reply. `CLAUDE_CODE_MCP_STARTUP_WAIT_MS` in the runner's environment changes the length of this wait but not the set of servers it covers, and it requires Claude Code v2.1.274 or later.

Opting one HTTP or SSE server into the startup wait takes a different command from the usual one, because `claude mcp add` has no `alwaysLoad` flag. The `claude mcp add-json` command accepts the key inside the server's JSON and writes it to `.claude.json`. In the runner image's Dockerfile:

```dockerfile
RUN claude mcp add-json core '{"type":"http","url":"https://mcp.example.com/mcp","alwaysLoad":true}' --scope user
```